Engineers on Aisha's product team keep quoting a findings attachment from three weeks ago, although two more rounds of interviews have changed the picture. She emails new versions, and people open the old ones.

A findings doc goes stale once the next round of interviews comes in. In Claude Cowork, Aisha can ask Claude to publish the themes as an artifact, which gives the product team one link:

```
Publish those themes as an artifact for the product team. Keep a "what shifted since last round" note at the top.
```

The note tells returning readers what has changed. To refresh the artifact, she re-runs the skill that produces the findings or schedules it. In her case that is `/interview-findings`, a custom skill that she saved from an earlier synthesis task.